**`mcp_server_created` and connector approvals**

`mcp_server_created` is the Activity Feed entry for a connector being added to a Claude Enterprise organization, either by an owner in claude.ai or through an Enterprise Admin API key's approval of a request. Owners approve a request by adding the connector, and that normally records this activity alone, without an `admin_connector_request_resolved` entry. The feed is part of the Compliance API and requires `read:compliance_activities` or `read:org_audit` to read.